**Five mistaken assumptions about custom tools in self-hosted sandboxes**

Each claim below concerns Claude Managed Agents (beta) and custom tools, the tools that your own code runs when the agent calls them. Each claim is wrong.

*"The worker host needs my Claude API key to return results."* It does not. Posting custom tool results is authorized by the environment key, which lets you keep the API key off that machine. The exception is Claude Models on Google Cloud (Anthropic managed), where a worker you write uses Google Cloud credentials in place of the environment key.

*"A custom tool can call anything on my network."* A tool served by the worker executes inside your sandbox. Its reach is the set of internal services, credentials and network egress that you configured for that sandbox, and it ends there.

*"Either prebuilt worker will do."* Only the SDK worker can serve custom tools. The `ant` CLI worker cannot register an implementation. With the sandbox-per-session pattern, the SDK worker is run inside the sandbox.

*"Declaring the tool on the agent is enough."* A declaration tells the agent that the tool exists, but a worker responds only to tools that were registered with it. When a declared tool has no worker or client behind it, the session halts with a `requires_action` stop reason. The pause lasts until something posts the result.

*"Running the sandbox myself makes the sessions zero data retention."* Managed Agents is not eligible for zero data retention (ZDR), with one exception: self-hosted Managed Agents under Legacy ZDR. A session is a stateful resource, and its transcript is kept until you delete it.